**Everyday questions about the MCP Inspector CLI**

The MCP Inspector CLI is the `--cli` mode of `mcp-inspector`. Each run connects to a Model Context Protocol server, performs one `--method` and exits. Below, `<server>` means the stdio command, URL or config entry being tested.

**Is tab completion available?** Yes, for bash, zsh and fish. The `--completion` flag prints a script for the shell you name, then exits without connecting to a server. In bash:

```bash
source <(mcp-inspector --cli --completion bash)
```

**Why doesn't a new flag complete after an upgrade?** The script has to be regenerated after upgrading, so run the `--completion` command again.

**Why does `␛` show up in a tool description?** The server sent an ESC control character, and the CLI displayed a visible stand-in for it. Everything printed from a server gets this treatment: names, descriptions, results, resources and error messages. A server therefore can't rewrite your terminal, set your clipboard or spoof the window title.

**Does that alter the data a script reads?** No. JSON output escapes control characters as `\uXXXX`, and the JSON is unchanged once parsed.

**How is a result kept in a file?** Give `--output` a path, and the result is written there instead of to stdout:

```bash
mcp-inspector --cli <server> --method tools/list --output tools.json
```

**Why does a saved `chart.png` contain JSON?** The default for `--output-format` is `json`, which stores the whole result pretty-printed. Add `--output-format raw` to get the decoded bytes of a single image, audio or blob block, or the text of the text blocks. That option works with `tools/call` and `resources/read` only.